**Verification and triage compared**

Anthropic's guide "Using LLMs to secure source code" (May 27, 2026) treats verification and triage as separate steps that follow model-driven discovery of vulnerabilities.

| | Verification | Triage |
|---|---|---|
| Question | Is the finding exploitable? | What is its patching priority? |
| Method | An agent tries to disprove the finding | Findings are deduplicated and rated for severity |
| Benefit | Less manual review effort | Less alert fatigue |

**Verification is adversarial.** The agent assumes each finding is a false positive, hunts for reasons it is wrong, and works from clear criteria for a true positive. This prompting matters most when the discovery agent supplied no proof of concept (PoC).

**Triage follows a rubric.** After deduplication, each finding is rated on six criteria:

- Reachability: can an attacker reach the code from a real entry point, or only internal code and endpoints?
- Attacker control: does untrusted input reach the sink intact, or is it sanitized or constrained upstream?
- Preconditions: does the bug need a non-default setting, a feature flag or a narrow time window?
- Authentication: is the attacker unauthenticated, a logged-in user or an admin?
- Read vs. write: can data only be read, or also modified?
- Blast radius: is one user affected or all, one tenant or the platform, userland or the kernel?

The guide says triage has become the bottleneck because models produce candidates so quickly. Too many duplicates or inflated severities may lead product engineers to stop reading reports, even urgent ones. Open source maintainers, who hear from many different users, are especially likely to be overwhelmed.

The `triage` skill in the accompanying repo covers both steps. It runs multi-vote verification on each finding, deduplicates across runs, re-ranks by derived exploitability, and outputs a short, ranked, owned list instead of a raw dump.